Auto mode is a permission mode in Claude Code in which a classifier reviews actions before they run. Shell commands and network requests are examples of what it examines. Wherever server-side checks are on, the server handles most of these checks, and it does so within the model requests that the session is already sending. In that arrangement, most checks don't need a separate classifier request from Claude Code.